**When to send, and keep, a `role: "system"` message**

A mid-conversation `role: "system"` message carries an operator instruction to Claude on models that accept system messages. Send one through the Claude API only when something has changed, and then leave it in place for the rest of the conversation. On models with preserved thinking, such as Claude Opus 5.6 and Claude Mythos 5.2, deleting the message or rewording it makes the thinking that comes after it invalid.